**Responding to a `retries_exhausted` idle**

The stop reason `retries_exhausted` tells a Claude Managed Agents (beta) client that the agent gave up on an error. With dynamic workflow runs, this idle may come before or after the agent read a run's ending notice, and it doesn't reveal which, so it never counts as done. What happens next decides the response:

- The session returns to `running` unprompted: the agent is taking its turn on a notice, so wait for the next idle.
- It stays idle: treat the agent's turn as failed, then either send a `user.message` so that the agent continues or read each run's result from `workflow_run.status_ended`.